**My understanding is that the container image in Anthropic's AWS example for Claude apps gateway already has the gateway config inside it. Is that right?**

Yes, that's correct. In the Claude apps gateway on AWS example, found at `examples/gateway/aws` in the anthropics/claude-code repository, the `Dockerfile` defines the runtime image for the `claude gateway` binary, and it bakes `gateway.yaml`, the gateway's configuration file, into that image. The same directory supplies `gateway.yaml.example` as a config template. Like the other files there, the `Dockerfile` is part of a working example rather than a supported production deployment, and it is meant to be adapted to your environment.